Between two polls of the Compliance API Activity Feed, more activities can pile up than one page of 5,000 holds. Draining them means repeating a `before_id` request, saving each page, and moving the cursor to the page's `first_id` unless that value is null. The cursor is persisted once, after `has_more` turns false, and it keeps working after a key rotation. This routine is called a catch-up loop:

```text
cursor = stored_cursor
loop:
  page = GET /v1/compliance/activities?before_id={cursor}&limit=5000
  store(page.data)
  if page.first_id is not null:
    cursor = page.first_id
  if not page.has_more: break
persist(cursor)
```